Older versions of the SDK and the `ant` CLI don't have `async_tools`, the Claude Managed Agents field that allows an agent to carry on while tool calls run. Use the latest version to get it. A second update may be needed for whatever serves the tool calls: if that is `EnvironmentWorker` or the session tool runner, update it before you start using async tools.